**Synthetic support dialogues that outgrow one reply**

To test a call-center simulator, Hana needs about 250,000 tokens of invented customer dialogues in a single consistent response. Ordinary requests stop short, since the models she has tried list 128K max output on the synchronous Messages API.

A beta option on the Message Batches API allows up to 300k output tokens. It is enabled with this beta header:

```
output-300k-2026-03-24
```

The supported models are Claude Opus 5.5, Claude Opus 5, Claude Opus 4.8, Claude Opus 4.7, Claude Opus 4.6, Claude Sonnet 5.5, Claude Sonnet 5, Claude Sonnet 4.6 and Claude Haiku 5.5. Hana submits the job as a batch request to one of those, with the header attached.

Both conditions matter: the higher ceiling applies to batches, and only for the listed models. Claude Mythos 5 is absent from the list, and its stated max output is 128K tokens.